**`anthropic-version` header on Update RBAC Group**

`anthropic-version` is an optional string header accepted by the Claude API's Update RBAC Group endpoint, `POST /v1/organizations/rbac_groups/{rbac_group_id}`, which changes an RBAC Group's name. Anthropic's curl example for the endpoint sends the value `2026-10-21`:

```bash
-H 'anthropic-version: 2026-10-21'
```

The header is listed as optional, so it is not a required part of the request. Update RBAC Group belongs to the RBAC Groups API, which is available to Claude Enterprise organizations only.